A developer building a price-comparison service wants Claude to click through retailer sites, but her job scheduler must record each model request itself, so she can't hand the whole loop to a helper. On Claude Platform, the browser toolset class in the Python and TypeScript SDKs (beta) supports this. The toolset connects Claude's browser use tool to a driver, her own subclass that operates the browser. The SDK's tool runner can run the agentic loop, but it is optional. She writes the loop around `client.beta.messages.create`, lists the toolset in `tools`, and answers each member call (one browser action, such as `navigate`) with `tool_result`, or `toolResult` in TypeScript.

```python
response = client.beta.messages.create(
    model="claude-opus-5-6",
    max_tokens=1024,
    tools=[browser],
    messages=messages,
)
# for each toolset call in response.content:
result = browser.tool_result(call)
```

Her loop must stop running a turn's calls after the first failure.